`source_origin` is a field of the Compliance API's `claude_file_imported` activity, which logs Claude downloading a file from a connector (MCP server). It gives the scheme, host and port the file came from, e.g. "https://files.example.com", leaving out the path and query. A host that could contain a key or token is shown as its match in the connector's host list, such as "*.example.com", or as "credential-redacted.invalid". The field is null if the organization has a customer-managed key.